A freelance contractor has inherited a client's repository where the testing notes live in scattered documents and several features have no automated checks at all. She wants the plans stored next to the code and the gaps filled. TestChimp MCP, listed in the Claude marketplace, handles both parts according to its listing. It keeps test plans as Markdown in the user's own repo, so her plans become plain text files that sit with the project. For the gaps, it writes Playwright tests, or fixes existing ones, in places where coverage is missing. Playwright is the test framework that the listing names, so the tests that TestChimp MCP produces or repairs for her client's untested features are Playwright tests.